With an evaluation on disk and the first round of cost levers applied, a Claude API developer can let Claude Code look for further savings instead of searching by hand. Start with the Claude API skill's `cost-optimize` command. Next, from the directory where the evaluation lives, launch the search, which the skill names `hillclimb`. The full sequence in Claude Code is:

```text
/claude-api cost-optimize
```

```text
/claude-api hillclimb
```